The team behind a literature-review assistant wants searches drawn only from a preprint archive, while page reading may go anywhere except an advertising host. Their current approach is a paragraph in the prompt asking the agent to stick to those sites.

Claude Managed Agents enforces this through domain filters on the `configs` entries of `agent_toolset_20260401`. `allowed_domains` names the only hosts a tool can reach, and `blocked_domains` names hosts it cannot reach. One entry may carry one of the two, never both. Since `web_search` and `web_fetch` each hold their own list, the team can use a different style per tool:

```json
{
  "type": "agent_toolset_20260401",
  "configs": [
    { "type": "web_search", "name": "web_search", "enabled": true,
      "allowed_domains": ["arxiv.org"] },
    { "type": "web_fetch", "name": "web_fetch", "enabled": true,
      "blocked_domains": ["ads.example.com"] }
  ]
}
```

The search list does not carry over to fetching, so each tool needs its own setting.